A 404 or 400 error in the "Eligible customers" workspace must not be cleared by turning on 30-day retention. That Claude Console workspace carries the requests a platform makes for customers confirmed as eligible for zero data retention (ZDR) on Covered Models under Legacy ZDR, and the setup check expects it not to have 30-day retention. Questions about the setup go to the platform's Anthropic account team.